Bad actor mode, the batch mode of the breakdown-diagnosis skill in the Claude for Manufacturing plugin, ranks a plant's assets by the downtime they cause. It instructs Claude always to rank them two ways: by total downtime minutes and by failure frequency. This matches how the plugin's `daily-production-report` skill ranks its downtime log. The stated reason is the same in both cases: the two rankings identify different problems, and those problems have different fixes.